**Q: I'm new to the claude-for-legal regulatory plugin. Once it spots that one of our policies falls short of a regulation, what keeps that finding from getting lost?**

That job belongs to the gap-surfacer skill in the regulatory-legal plugin of Anthropic's claude-for-legal repository. Its stated purpose begins, "Gaps get found and then forgotten." A gap is a place where a policy doesn't meet what a regulation requires.

The skill ingests the gaps found by the policy-diff skill and tracks each open one, with its remediation status, until it is closed. It surfaces which gaps are open and aging, routes them to the owners responsible for closing them, and notifies those owners through Slack. Every Slack message needs the user's confirmation before it goes out.